A platform lead at a telecom operator maintains custom add-on code on top of the Model Context Protocol (MCP) because the core protocol lacks something his teams need. The add-on has nothing to do with sign-in or permissions. He would like the need to be heard by the people who work on optional additions to MCP.

He can raise it with the MCP Enterprise Interest Group (Enterprise IG). Requirements for extensions other than authorization are bundled by the Enterprise IG and provided as input to the Extensions WG, one of its related Working Groups.

The exception matters: enterprise auth requirements take a different path and go to the Authorization IG. Since his need is not about authorization, the Extensions WG is its destination. The Enterprise IG passes along the requirement and does not write the specification change.